Inside a `message_delta` event of the Claude API's raw SSE (Server-Sent Events) stream, `stop_reason` and `usage` sit at different depths. `stop_reason` is nested in the `delta` object, whereas `usage` is a top-level key of the event, next to `type` and `delta`.

```
event: message_delta
data: {"type":"message_delta","delta":{"stop_reason":"end_turn"},"usage":{"output_tokens":12}}
```

A raw HTTP client would read `delta.stop_reason` as `end_turn` and `usage.output_tokens` as 12 from this line.